# Forum thread: "Our Go service registers S3 buckets. What changes for a customer on Google Cloud?"

**Question.** We're on Claude Platform with Enterprise Frontier Safeguards (EFS). A Go service of ours already calls the Admin API for storage. A customer wants to hold their own Google Cloud Storage bucket. Is there another endpoint? A teammate's Python snippet uses `user_profile_id`, and I can't find that spelling in Go.

**Answer.** The endpoint stays `POST /v1/organizations/external_storage`, and the calls are the Admin API ones for customer-owned storage. Three points need attention.

*The cloud.* Send the request you would send for a customer's Amazon S3 bucket, and replace the `aws` provider configuration with the `gcp` one used for registering a Cloud Storage bucket. The customer's profile ID stays in the request.

*The spelling.* Go capitalizes both fields:

| SDK language | `user_profile_id` | `provider_config` |
|---|---|---|
| Go, C# | `UserProfileID` | `ProviderConfig` |
| Java | `userProfileId` | `providerConfig` |
| PHP | `userProfileID` | `providerConfig` |

Java and PHP differ only in the case of the final letter of the profile field.

*The credential.* If your service also onboards customers, keep its credentials apart. This call needs the credential for Cloud Storage requests, not the one for onboarding calls.

**Follow-up.** Could we register now and fill in `UserProfileID` once our records are updated?

**Answer.** No. The user profile is what ties the bucket to a single customer, and it can be set only while connecting the bucket. Leave it out and it can't be added afterward, and other customers' data can end up in that bucket. Wait until you have the ID of the customer's approved profile, then make the call.